A freelance crypto accountant starts a balance check for a client and gets a short error message instead of numbers. She needs to know whether to fix something or simply wait.

The tres-asset-balance-validation skill in the TRES Finance plugin for Claude Code compares TRES balances with DeBank and needs a DeBank API key. It tells Claude to handle two DeBank API errors with specific wording:

- On a `401` error, display "Invalid API key" in the artifact.
- On a `429` error, display "Rate limited — reload in 60s".

If she sees the first message, the key is what needs attention; a free DeBank key is available at cloud.debank.com. If she sees the second, the message itself gives the step: reload in 60 seconds.